When a workload on the Claude API still misses its evaluation targets on Claude Opus 5.6, even after the effort level has been raised, the next step is the strongest model Anthropic makes available to every customer. That model targets hard reasoning problems and agents that run over long horizons. Its name is Claude Fable 5.2, the current Fable, and requests select it with `claude-fable-5-2`. Anthropic advises trying Claude Opus 5.6 first for most jobs.